Ingrid, a research programmer, keeps a copy of Git inside her project at `C:\dev\env\myproject\Git` and has it on her `PATH`. The `git` command works in her terminal, but when she launches Claude Code from `C:\dev\env\myproject`, it doesn't find Git Bash.

This is deliberate. When Claude Code on Windows looks for bash through the `git` on `PATH`, it passes over a `git` located in the folder it was launched from. It also passes over one below that folder whose path contains `node_modules` or a virtual-environment folder such as `.venv` or `env`. The rule keeps Claude Code from running an executable that a project placed there. Ingrid's copy is below the launch folder and its path includes `env`, so it is skipped.

She can name it explicitly in settings.json:

```json
{
  "env": {
    "CLAUDE_CODE_GIT_BASH_PATH": "C:\\dev\\env\\myproject\\Git\\bin\\bash.exe"
  }
}
```